A hair salon's assistant is meant to carry color formulas and cut preferences from one visit to the next, yet its notes also hold chatter about vacations and pets. The developer started building a keyword filter to drop the off-topic lines.

A sentence in the prompt is the more direct approach. The assistant runs `claude-sonnet-5-6` with the Claude API's memory tool, through which Claude requests writes to files under `/memories` and the application stores them. A prompt can guide what Claude chooses to write there, using the pattern "Only write down information relevant to <topic> in your memory system." For the salon, that becomes:

```text
Only write down information relevant to hair color formulas and cut preferences in your memory system.
```

The tool entry does not change: `{"type": "memory_20250818", "name": "memory"}` is its entire configuration, so the topic is expressed in the prompt.